**Q: Is the Activity Feed a complete log of what happens to scheduled tasks? I've worked with the Compliance API for a while and always treated it as one.**

For scheduled tasks it isn't, and there are two gaps. First, the Compliance API's Activity Feed records nothing when a user creates a task, edits it, or deletes it. Second, deleting a task also deletes the sessions that its runs started, and the feed doesn't record those session deletions either. A feed with no such events therefore doesn't show that tasks and their sessions were left untouched. Because the deleted sessions can't be recovered through the Compliance API, a Claude Enterprise organization should regularly export the transcripts it must keep from the remote session endpoints, which return cloud runs of Cowork scheduled tasks.